A developer running a language-tutoring app shows staff a list of the notes the tutor agent keeps about each learner. Clicking a row should open the whole note, in its most recent state.

In Claude Managed Agents, those notes are memories inside a memory store, a beta feature that carries information from one session to the next. Fetching one memory by its ID gives back the full text. In the Python SDK, with `mem` as the memory and `store` as its store:

```python
retrieved = client.beta.memory_stores.memories.retrieve(
    mem.id,
    memory_store_id=store.id,
)
print(retrieved.content)
```

The underlying request is `GET /v1/memory_stores/{memory_store_id}/memories/{memory_id}`. Whenever it is called, the response holds the latest version of that memory, which is what the staff view needs. Earlier states come from the separate memory version endpoints.